**Need a reusable skeleton for two files plus a request, contents swapped in at runtime. Claude API. Anyone?**

This template numbers each file with an `index` attribute and marks the variable text with placeholders in double braces:

```xml
<documents>
  <document index="1">
    <source>annual_report_2023.pdf</source>
    <document_content>
      {{ANNUAL_REPORT}}
    </document_content>
  </document>
  <document index="2">
    <source>competitor_analysis_q2.xlsx</source>
    <document_content>
      {{COMPETITOR_ANALYSIS}}
    </document_content>
  </document>
</documents>

Analyze the annual report and competitor analysis. Identify strategic advantages and recommend Q3 focus areas.
```

Replace `{{ANNUAL_REPORT}}` and `{{COMPETITOR_ANALYSIS}}` with the text of each file. The `<source>` tag carries the file name and `<document_content>` holds the body. Keep the analysis request under the closing `</documents>` tag, because long material first and the query last is the recommended order for current Claude models, including Claude 4.6 and later and Claude Haiku 4.5.